Claude Managed Agents, a beta feature, is not eligible for ZDR (zero data retention). A single exception applies, which is self-hosted Managed Agents under Legacy ZDR. A session in Managed Agents is a stateful resource, and its transcript persists until the developer deletes it.